**Q: Am I right that scans from the Claude Security plugin for Claude Code run on my own machine, and that I don't need to get extra Claude access for them?**

Yes, on both counts. A scan from the Claude Security plugin runs inside your Claude Code session, on your machine. It uses the Claude access you already have. The range of targets is wide as well: you can scan any repository that you are able to clone, so the question to ask about a given codebase is simply whether you can clone it. Keep in mind that the plugin is in beta.